**Q: Why is Claude's half of a voice call missing from a Claude Duet transcript?**

I fetched the session through the Compliance API and assumed that I'd broken pagination. What else should I expect not to find?

**A:** Claude's side of voice calls isn't included in Claude Duet transcripts, so further paging won't bring it back. The remote session endpoints return these sessions in beta, with `product_surface` set to `claude_duet`, and the transcripts leave out content that includes:

* Claude's side of voice calls
* Memory, internal tools, and many other tools' inputs and results
* Helpline and election information banners
* Claude's earlier turns in a session that was moved from another product

The list isn't exhaustive, so don't treat a Claude Duet transcript as a full record of the session.